**Two things seem absent from local session transcripts: the instructions the session started with and the citations on answers. Am I reading the wrong fields?**

You aren't. The Compliance API leaves both out of transcripts for local sessions, which are the sessions that run on users' machines. The system prompt isn't returned, and a marker message stands in for it, so don't store that marker as if it were the real prompt. Citation metadata is also absent from the `text` blocks in these transcripts. What you can count on is the user prompts, the assistant responses, and the tool activity.